**My `cmek` control is enabled, but `eu` isn't in `external_key_ids`. Is the response broken?**

That response is normal. In Google-managed data controls, the beta Claude API settings for Claude on Google Cloud's Agent Platform, an enabled `cmek` (customer-managed encryption key) control has two maps keyed by region code. `external_key_ids` gives the ID of the External Key configured for each region (`ekey_...`), and any region without a key is left out, so a missing `eu` means no key is configured there. The second map, `status`, reports each region's status for the control. It can have gaps too: a region that your organization is not offered may have no entry. Anthropic may also add regions, so write code that tolerates both missing and new codes.